The parse helpers in the Anthropic Python and TypeScript SDKs, such as `client.messages.parse()` in TypeScript, read the first `text` block of a structured outputs response. That is a poor fit when the request also uses server tools like web search, since an earlier block can contain JSON or text that Claude wrote around a tool call. For requests pairing `output_config.format` with server tools, call `client.messages.create()` and read the last `text` block.